**Quick check before I update my paths: the road trip planner folder in claude-quickstarts uses a hyphen rather than an underscore?**

Correct. In anthropics/claude-quickstarts the directory is `roadtrip-planner`, with a hyphen, and its full path is `managed-agents/roadtrip-planner`. The old directory in anthropics/claude-cookbooks was `roadtrip_planner`, with an underscore, at `managed_agents/roadtrip_planner`. The parent folder is spelled differently as well: `managed-agents` in the quickstarts repository and `managed_agents` in the cookbooks. The new directory name is one of three things that changed when this Claude Managed Agents example moved, along with the setup and teardown method and the configuration names.